Admin API keys have the same limits as other API keys when it comes to telemetry destinations, according to Anthropic's Claude changelog entry of December 16, 2026. Either kind of key can view a telemetry destination and run a test on it. Neither kind can add a new destination, change an existing one or delete one. The entry states the rule for "API keys, including Admin API keys", so holding an Admin API key does not restore the ability to make changes.